How many `AGENTS.md` files were handed to Claude Code's engine, and how many `@` imports came with them, is recorded as `file_count` and `import_count`. The same telemetry row holds `mode`, `total_content_length`, `walk_failed` and `yielded`, the last showing that the `claude-md-or-agents-md` mode stood down because the project has its own `CLAUDE.md`. A single `$.telemetry.mark` for feature `agents_md` accompanies it, reading `ok`, or `sad` with `walk_failed` as the reason. This row, sent by the agents-md mod at the first context of a load in the two modes that load `AGENTS.md`, is `agents_md_load`.